A podcast-editing tool builds its Claude requests over raw HTTP, with its own JSON builder and its own parser for streamed output. The company now wants the traffic to go through its Google Cloud project, and the maintainer has budgeted two weeks to rewrite the builder and the parser.

Those two pieces can stay as they are on Claude Models on Google Cloud (Anthropic managed), the Claude API that Anthropic operates behind a Google Cloud project. Request bodies, streaming and responses match the Claude API, as do the `anthropic-version` and `anthropic-beta` headers.

The URL is what differs: requests go to the host `claude.googleapis.com`. Authentication changes too. A raw HTTP caller sends `Authorization: Bearer <Google access token>` and omits both `x-api-key` and `anthropic-workspace-id`, because the workspace ID is part of the URL. Feature availability is set per platform, so each feature the tool uses should be checked.